**Self-test: predict the credential that the `ant` CLI uses**

Four short cases follow for `ant`, a command-line tool for Claude Platform. A profile is a named configuration file that `ant` and the Anthropic SDK both read, and WIF is Workload Identity Federation.

**Case 1.** `ANTHROPIC_API_KEY` is exported, and you make an API request with `--profile` on the latest version of `ant`.
*Answer:* The profile is used. The flag sits outside the SDK's precedence order, and such requests disregard `ANTHROPIC_API_KEY`, `ANTHROPIC_AUTH_TOKEN` and `ANTHROPIC_BASE_URL`.

**Case 2.** An active profile exists, and one `ANTHROPIC_GOOGLE_CLOUD_*` variable is set. No flag, key, `ANTHROPIC_PROFILE` or federation variable is present.
*Answer:* Google Application Default Credentials. The settings for Claude Models on Google Cloud (Anthropic managed) are the project, the workspace ID and the location, given by `--google-cloud-*` flags or those variables. One setting is enough to engage them, and they outrank the active profile while ranking below the federation environment variables.

**Case 3.** The WIF variables and `ANTHROPIC_WORKSPACE_ID` are set, with no profile in use. Does the exchange receive that workspace?
*Answer:* No. Without a profile, `ant` leaves the variable out of the exchange. Write `workspace_id` in a federation profile and set `ANTHROPIC_PROFILE` to the profile's name.

**Case 4.** You apply that fix, and an SDK program shares the shell with the WIF variables still exported. What does the SDK load?
*Answer:* It loads `<config_dir>/configs/<name>.json`, since `ANTHROPIC_PROFILE` takes precedence over the federation variables. Should that file be absent, the SDK reports an error and does not fall back to them.